**Q: How big is the finished report from the initiating-coverage skill supposed to be?**

Task 5 (Report Assembly) of the initiating-coverage skill, in Anthropic's financial-services repository, specifies a comprehensive equity research report in .docx format with four size targets. It should run 30-50 pages, with 30 as the minimum. The word count is 10,000-15,000 words, and 10,000 is the floor. The document should also carry 25-35 charts embedded as images and 12-20 comprehensive tables. The chart range matches the 25-35 charts that Task 4 of the same skill has to supply before assembly begins.